**Data handling arrangements for the Claude API**

Anthropic's data handling arrangements for the Claude API number three. The first is legacy zero data retention, abbreviated Legacy ZDR. The second is HIPAA readiness. The third is Enterprise Frontier Safeguards, abbreviated EFS ZDR, which is in beta. None of them should be assumed to cover the whole API, because coverage is set feature by feature. Anthropic's feature eligibility table shows which API features fall under each arrangement.